**Skill scanning for MCP connectors**

Skill scanning is a check that Anthropic runs on skills that MCP servers serve to Claude through the MCP Skills extension. It covers two kinds of connector. Skills from directory connectors are scanned. Skills from custom connectors are scanned in Enterprise organizations that have security scanning turned on. A scanned skill has to meet additional limits on fetch time, file types and paths, and the scan is able to block a version of the skill from loading.